Meeting customers where their compliance posture already lives is how Anthropic describes a choice of access routes for its Microsoft add-ins. An organization that already has a large language model (LLM) gateway can send traffic through it to Claude models on Microsoft Foundry, Amazon Bedrock, or Google Cloud's Vertex AI. Using a Claude account is the alternative. Either route gives access to both Claude for Excel and Claude for PowerPoint.